**Q: I keep writing `usage.total_tokens` for a background task in the Python Agent SDK and it doesn't work. What kind of object is `TaskUsage`, and what does it hold?**

`TaskUsage` is a TypedDict, so read it with keys, as in `usage["total_tokens"]`, instead of attributes. In the Python Agent SDK (`claude-agent-sdk`), it holds token and timing data for a background task, which is work tracked outside the main turn, such as a backgrounded Bash command or a subagent.

```python
class TaskUsage(TypedDict):
    total_tokens: int
    tool_uses: int
    duration_ms: int
```

All three values are integers. `total_tokens` is the token figure, `tool_uses` counts tool calls, and `duration_ms` gives the elapsed time.